**Several subagent reports, one model call**

If three subagent reports are queued in an auto mode session, the Claude Agent SDK for TypeScript handles them with a single shared model call, a behavior introduced in version 0.3.321. The host still sees three messages and three results, because each report keeps its own. The first two finish with an empty `result` and `num_turns: 0`, and the third, as the last report, is the exception.